`FileListParams.builder().scopeId(session.id())` narrows a file listing to a single Managed Agents session in the Anthropic Java SDK. The same builder also receives the beta name `managed-agents-2026-04-01` through `.addBeta(...)`. What comes back covers the session's output files and the files that were mounted into it, so test `downloadable()` on each entry before downloading.

```java
var page = client.beta().files().list(FileListParams.builder()
    .scopeId(session.id())
    .addBeta("managed-agents-2026-04-01")
    .build());
for (var entry : page.autoPager()) {
    if (!entry.downloadable().orElse(false)) continue;
    System.out.println(entry.id() + " " + entry.filename());
}
```